"The summary must keep every open defect and its room number," says the lead of a construction punch-list assistant running on Claude Opus 5.5. She assumes that means building her own summarizer.

It does not. Server-side compaction on the Claude API has an `instructions` parameter that takes a custom summarization prompt, so her requirement can go there.

What the summarizer can see depends on the kind of compaction. Opus 5.5 is a model with preserved thinking, where earlier `thinking` blocks are tied to the conversation that produced them. On such models, threshold compaction with custom `instructions` writes its summary without the earlier thinking. The summarizer in on-demand compaction always reads that thinking. If some defects were worked out only in reasoning, on-demand compaction is the variant that sees them. It is the `compact-2026-09-04` beta, and model and platform availability should be checked first.